Engineers using a hardware company's question-answering bot complain that its replies stop short. The bot has only search enabled, and the details they need sit deep inside long public specifications, far past the short excerpts that appear in search results.

The fix on Claude Platform is to add the web fetch tool next to the web search tool. This pairing is useful when the answer lives in long-form content, such as documentation pages, articles or specifications, that a search snippet can't fully capture. Search locates the specification, and fetch pulls the complete page so that Claude can cite specific passages from it.

In the Claude API request, the developer keeps `{ "type": "web_search_20260209", "name": "web_search" }` in the `tools` array and adds `{ "type": "web_fetch_20260209", "name": "web_fetch" }` beside it.